Ten pieces of information describe an owner's task before it becomes a skill. Task is the owner's name for it, Trigger is what prompts it (a date, an email, a request), and Frequency is weekly, monthly or ad hoc. Sources and Sequence cover inputs and steps. Rules holds thresholds, exclusions and exceptions, while Judgment marks where the owner decides, not the process. Output is what exists at the end and who sees it, Never is what it must not do on its own, and Time is the duration by hand. Together they form the capture checklist of `build-agent` in Anthropic's Small Business plugin.